**Q: I've never managed to stick with writing tests first. Has anyone said Claude Code changed that habit for them?**

Diego Mateos, a Senior Machine Learning Engineer at Rakuten, said so in Anthropic's Rakuten case study. He was talking about test-driven development, where tests come first and features are then built to pass them. In his words: "I wasn't naturally using test-driven development before, but Claude Code makes it so easy. It generates comprehensive tests instantly, then builds features that pass them."

Mateos added that this had completely changed how he develops and had made him "a much more efficient engineer."